Forty lines of a ticketing startup's Python script do nothing but request one batch of results after another, all to count how many recipients an employee's personal Claude plugin has. The developer would like to delete that loop.

The Anthropic Python SDK handles the paging for this Plugins API call. A share is an entry saying who the owner of a member-owned plugin has shared it with, and `shares.list` takes the plugin ID:

```python
client = anthropic.Anthropic()

shares = client.organization.plugins.shares.list("plugin_01Mr2wP7sU3aJ8vX5cY6nS9t")

count = 0
for share in shares:
    count += 1
print(count)
```

Iterating with `for share in shares:` automatically fetches more pages as needed, so the hand-written loop can go. Passing the ID of an organization-owned plugin returns `404`. The call works for Claude Enterprise organizations only and needs an Enterprise Admin API key with the `read:plugins` scope.